**No `pattern`, no header, just `model_binding_mismatch`. Is my logging broken?**

Your logging is probably fine, because this result carries neither a `pattern` nor a header. On the Claude API, a replayed `thinking` block goes through two preserved-thinking checks. The model check asks whether the current model reads blocks from the model that produced them, and the prefix check asks whether the earlier conversation is unchanged. `model_binding_mismatch` comes from the model check. It means that the conversation reached a model that cannot read its earlier thinking, which happens on a downgrade, a route to a cheaper model, or a fallback. Look for code that picks a model ID for each turn, and for router or fallback logic.